The booking assistant of a sailing school is getting tracing for its Claude calls. Its PHP developer typed the import lines from memory, put every tracing class under the same prefix, and now the editor underlines two of them.

A tracing setup for the Anthropic PHP SDK draws on two OpenTelemetry namespaces. `Globals` comes from `OpenTelemetry\API`, and `TraceContextPropagator` from `OpenTelemetry\API\Trace\Propagation`. The classes that build the setup, namely `Sdk`, `TracerProvider`, `SimpleSpanProcessor` and `ConsoleSpanExporterFactory`, are under `OpenTelemetry\SDK`:

```php
use Anthropic\Client;
use OpenTelemetry\API\Globals;
use OpenTelemetry\API\Trace\Propagation\TraceContextPropagator;
use OpenTelemetry\SDK\Sdk;
use OpenTelemetry\SDK\Trace\SpanExporter\ConsoleSpanExporterFactory;
use OpenTelemetry\SDK\Trace\SpanProcessor\SimpleSpanProcessor;
use OpenTelemetry\SDK\Trace\TracerProvider;
```

She had placed `Globals` and `TraceContextPropagator` under `OpenTelemetry\SDK`, so moving those two to their `API` paths fixes the imports.